Checking whether a copy of a memory is stale can be done by hashing its UTF-8 bytes with SHA-256 on the client. The result can match the server's value because the server does not normalize the content, and the same hash can be supplied as a `content_sha256` precondition when updating. The Anthropic Terraform provider's `anthropic_beta_memories` data source exposes the server's digest, 64 characters of lowercase hex, as the `content_sha256` attribute of an item, filled in under both the "basic" and "full" settings of `view`.